Inference hooks, available to Claude Enterprise organizations, allow or deny each governed request and each covered file in real time. A governed request is an inference request behind a user's conversation or session. A covered file is an upload that falls within file checks, a beta capability limited to some uploads on claude.ai. The verdict comes from the AI security server, an HTTPS service operated by the organization or its security vendor. Only allow and deny are possible verdicts; rewriting or redacting a prompt is not supported.